One Bull job per recording file is the unit of work in the queued version of the Zoom plugin's Recording Download Pipeline. When a `recording.completed` event arrives, the meeting details are read from the request body:

```javascript
const { uuid, recording_files, topic } = req.body.payload.object;
```

A loop over `recording_files` then enqueues `{ file, meetingUuid: uuid, topic }` for each entry. After the jobs are added, `res.status(200).send()` answers the request with HTTP 200. This logic lives in the POST route registered at `/webhook`.